A game studio is building an agent on Managed Agents that reads engine documentation while helping with build problems. The developer is about to write a custom page downloader, and also wants the agent confined to a few vendor sites with a ceiling on page size.

Managed Agents already includes web fetch, the tool that lets Claude retrieve full content from webpages and PDF documents. It is part of the agent toolset and is on by default once the toolset is added, so the custom downloader is unnecessary.

Both restrictions go on the toolset's `web_fetch` entry. Domain lists are set there, and they take domains with no paths, so the developer lists each vendor's domain without a subdirectory. `max_content_tokens` is set there too and guards against large content consuming excessive tokens. The Messages API differs: a `web_fetch` tool must be added to the request's `tools`.